**Sign-in on the host with AWS or Google (Claude Desktop on 3P)**

Sign-in on the host lets Claude Code authenticate with AWS or Google credentials that are kept on the SSH machine. It applies to SSH remote sessions in Claude Desktop on third-party (3P), in which the Claude Code engine runs on a remote host while the interface stays on the device. The feature needs Claude Desktop 20.12914.0 or later and a Linux or macOS host. In this mode Claude Desktop passes no credential. Every user sets up every host one time, working in a terminal on that host.